Chat and Cowork in Claude Desktop on Claude for Government let Claude create files on the user's device. The places where those files land include these:

- A folder that the user attached to a Cowork task.
- The working folder that each task or conversation has inside the application data directory, where Claude Desktop keeps its local data.
- The user files directory, `~/Claude` by default, for artifacts, which are interactive pages that Claude writes.